**Design Note: One Impact Report from Claude, Many Readers**

A nonprofit's impact report reaches people who read in very different ways. With Claude, that range can be handled in three layers, plus a check that comes before distribution.

**The core report serves both close readers and skimmers.** Claude formats it with a clear information hierarchy, intentional typography, a cohesive color palette and professional data visualizations. Each section pairs comprehensive data with scannable presentation, so a board member finds depth and a donor who skims still sees the results.

**Tailored versions change the emphasis while keeping a unified voice.** A single follow-up prompt can request all three:

> Create a foundation-focused version emphasizing measurable outcomes and cost-effectiveness, a donor version highlighting individual stories and community impact, and a board version with strategic insights and operational metrics.

**Social media posts are the shortest layer.** Ask Claude to extract the 5-6 most compelling statistics from the report and turn them into shareable posts. Each metric gets a brief caption saying why it matters, which helps donors understand the organization's impact quickly.

**Verification comes before sharing.** Claude is strong at analyzing data and shaping it into persuasive narrative, yet critical metrics should always be checked against the organization's source records before anything goes to funders or other stakeholders. Accurate figures help preserve their trust. Because the tailored versions and posts draw on the report's numbers, those numbers need to be right wherever they appear.